A finance analyst reads an old budget memo and cannot tell who wrote it, which project it belonged to, or what was decided as a result. She suspects an AI model handed the same memo would face the same gap, and she asks how a tool could supply that background.

Glean, a partner product in the Claude Marketplace, answers with its Enterprise Graph. Glean's listing says the Enterprise Graph connects company knowledge with the people, projects, and decisions behind it. For the analyst's memo, those are exactly the missing links: an author, a project and an outcome. The listing files this under "Ground AI in company context" and claims that these connections help Claude understand how work gets done.